`.SetExtraFields(map[string]any)` is a method on request structs in the Anthropic Go SDK. It sends non-conforming fields in the request body to the Claude API. If an extra field's key matches a struct field, the extra value overwrites it, which lets you send a type other than the declared one. For security reasons, use the method only with trusted data. Here `p` is an illustrative request struct:

```go
p.SetExtraFields(map[string]any{
	"x": 0.01, // send "x" as a float instead of int
})
```